*If I split one heavy script into four small ones, does each get its own memory allowance? Asking about async tools in Claude Managed Agents.*

No. The server limits the memory that a thread's open scripts use together, so four scripts that are open in the same thread draw on one limit. Under async tools (beta, header `managed-agents-2026-04-01`), each script counts toward it, and so do the script's data and its open calls.

The ceiling also moves. The limit can be lower while other threads or sessions use a lot of memory, so a workload that fit in one run may not fit in another. Once the scripts pass the limit, the server ends one or more of them, closes their open calls, and gives the agent an error.